**Could I give my Claude Code subagents a 30-minute prompt cache lifetime? Five minutes feels short for my workflows.**

Thirty minutes isn't an option. `CLAUDE_CODE_SUBAGENT_PROMPT_CACHE_TTL` chooses the prompt cache TTL (time to live) for requests outside the main conversation, such as subagents, workflows, and background work, but Claude Code accepts only two values: `5m` and `1h`.

For something longer than five minutes, choose the hour:

```bash
export CLAUDE_CODE_SUBAGENT_PROMPT_CACHE_TTL=1h
claude
```

Weigh the cost first, because the API bills 1-hour cache writes at a higher rate. The variable requires Claude Code v2.1.242 or later.